The delegate/event stream is the output that the Zoom Video SDK for macOS emits in the app architecture described by the partner-built Zoom plugin in Anthropic's knowledge-work-plugins repository. It flows back into the Session Coordinator, the component that calls the SDK, and the coordinator in turn drives the view/window render state. Three lines of the plugin's Mermaid flowchart show this path, where `SDK` is the Zoom Video SDK macOS node and `Coord` is the Session Coordinator:

```
SDK --> Events[Delegate/Event Stream]
Events --> Coord
Coord --> Render[View/Window Render State]
```